**Why a developer's telemetry variable can disappear when Claude Code starts**

A developer who sets an OpenTelemetry export variable for Claude Code may find that it has no effect and that the debug log holds a warning about it. The cause, from v2.1.217 onward, can be an `OTEL_EXPORTER_OTLP_*` variable that an administrator placed in managed settings for all users. Claude Code drops developer-set variables that conflict with the managed one as it starts up. Running `claude --debug-file <path>` writes a debug log to that path. This explanation doesn't cover sessions whose collector comes from the Enterprise Admin Console, which these rules don't describe.